**When Claude's approval disappears from a pull request**

A developer pushes another commit and finds that Claude's approval has been dismissed on GitHub. This is the normal result of a push: while evaluating it, Approvals requests the dismissal of Claude's earlier approval. Getting the approval back depends on the new commit, because Claude approves it only on the condition that the check passes once more. The check to watch on the pull request is the one named **Claude Approvals**.